The developer of a spreadsheet-analysis app wants Claude to run code against uploaded sales figures. Before switching that on for a model, she queries the Claude Platform Models API, sees two similarly named fields about code execution, and is unsure which one to trust.

The two fields answer different questions:

- `capabilities.server_tools.code_execution` reports whether the model accepts the code execution tool.
- The top-level `capabilities.code_execution` reports whether code can call the other tools in the request.

For the spreadsheet app, the question is whether the model takes the tool at all, so the nested `capabilities.server_tools.code_execution` is the field to read. The top-level field would matter if she wanted to know whether code can call her request's other tools, such as her own currency lookup. The `capabilities.server_tools` field was added on October 6, 2026, to the responses of `GET /v1/models` and `GET /v1/models/{model_id}`.